**Just finished installing the MCP tunnel chart for Claude Enterprise on Kubernetes. Is `values.yaml` all I need to hand to the next engineer?**

Not quite. Record the chart version and the chart digest beside `values.yaml`, because each later change to the install needs them. These are the two values that you verified and placed in the chart reference:

```
oci://us-docker.pkg.dev/anthropic-public-registry/charts/tunnel:<chart-version>@<chart-digest>
```

The version is the part after the colon that follows `tunnel`, and the digest is the part after `@`. Do this whether you installed with Helm, Argo CD or `kubectl apply`, so that whoever changes the deployment finds the values, version and digest together.